# Comparison: five Claude Code flags that change configuration at launch

Claude Code reads its configuration from `settings.json` files. The CLI flags below adjust that configuration when you start a session, each with a different reach.

| Flag | Reach |
| :- | :- |
| `--verbose` | Overrides one setting, `viewMode` |
| `--teammate-mode` | Overrides one setting, `teammateMode` |
| `--settings` | Overrides the keys you supply |
| `--setting-sources` | Selects which setting sources load |
| `--safe-mode` | Disables your customizations |

The two narrowest flags each shadow a single setting for the session. `--verbose` turns on verbose logging and shows full turn-by-turn output. It is unrelated to `-v`, which is short for `--version` and prints the version number. `--teammate-mode` decides how the teammates in an agent team display, taking `in-process`, `auto`, `tmux`, or `iterm2`, with `in-process` as the default.

`--settings` accepts a path to a JSON file, as in `claude --settings ./settings.json`, or an inline JSON string. A file must be a regular file no larger than 2 MiB. Keys you set win over the same keys in your settings files for the session, with the exception that most lists merge. Keys you leave out retain their file-based values.

`--setting-sources` supplies no values of its own. It names what to load, as a comma-separated list of `user`, `project`, and `local`, such as `claude --setting-sources user,project`.

`--safe-mode` is for troubleshooting a broken configuration or testing whether a customization triggers automatic model fallback. It sets `CLAUDE_CODE_SAFE_MODE` and leaves some managed configuration on. In contrast to `--bare`, it keeps authentication, model selection, built-in tools, and permissions working normally.